**Question: Before I bother our network team: what has to be ready to register a Managed Agents webhook?**

Two things: a reachable URL and a list of events.

The URL must use HTTPS, listen on port 443, and have a hostname that resolves publicly. Plain HTTP, another port, or a name known only to internal DNS does not meet the constraint, and that part is the request for your network team.

The event list is your decision. Subscriptions are made per `data.type`, the field that names the kind of event, for example `session.status_idled` or `vault_credential.refresh_failed`. An endpoint receives only the types it subscribes to, so select every type your handler branches on.

Both are entered in the Console under Manage -> Webhooks, which also shows the `whsec_` signing secret once at creation.